The **Products** step of the Claude for Government organization setup wizard holds switches for the Claude products that members sign in to, such as Claude Desktop, Claude Code, and Claude for Microsoft 365. Turning a product on allows the organization's members to sign in to that application. There is one exception: if the tenant administrator has turned the product off for the whole tenant, the organization's switch does not let members in.